An executive assistant handles her director's schedule and also keeps quick written reminders in Wispr Flow. She has seen that Claude can reach recorded meetings there, but her work depends on calendar entries and notes, so she looks for the operations that cover those.

The Wispr Flow integration in the Claude marketplace has three calendar tools:

```
get_calendar_event
search_calendar_events
resolve_calendar_link
```

It also has two tools for scratchpad notes, the notes kept in Wispr Flow:

```
get_scratchpad_note
search_scratchpad_notes
```

Each group includes a `get` tool and a `search` tool, and the calendar group adds `resolve_calendar_link`. The Wispr Flow listing describes related abilities in plain terms: Claude can resolve calendar invites, and it can search and reference scratchpad notes alongside meeting history. With Wispr Flow connected, she asks for these things in natural language.